A successful call to the Claude API's List Effective Spend Limits endpoint, which only Claude Enterprise organizations can use, returns two top-level fields, `data` and `next_page`. Each item in `data` has this shape, and the object type is called SpendSummary:

```json
{
  "actor": {"deleted": false, "email_address": "email_address", "name": "name", "type": "user_actor", "user_id": "user_01WxYzAbCdEfGhJkMnPqRsTu"},
  "amount": "50000",
  "auto_raise": null,
  "currency": "USD",
  "period": "daily",
  "period_to_date_spend": "12050.5",
  "scope": {"type": "user", "user_id": "user_01WxYzAbCdEfGhJkMnPqRsTu"},
  "source": {"type": "user", "user_id": "user_01WxYzAbCdEfGhJkMnPqRsTu"},
  "spend_limit_id": "spend_limit_id"
}
```

The request path is `GET /v1/organizations/spend_limits/effective`.